**Q: Our Claude API organization webhook gets `external_key.failed`. To add recovery events I just send the new type and it gets appended, right? And `[]` unsubscribes from everything?**

Neither is correct. In `POST /v1/organizations/webhooks/{webhook_endpoint_id}`, `enabled_events` replaces the entire set of event types delivered to the endpoint. Sending only the new type would drop `external_key.failed`, so list everything you want:

```json
{"enabled_events": ["external_key.failed", "external_key.recovered"]}
```

An empty list doesn't clear the set; it leaves the set as it was. To stop deliveries, set `state` to `"disabled"`, keeping in mind that events occurring while it's disabled are never delivered.

This beta API requires `anthropic-beta: webhooks-2026-10-07`, must be turned on for your organization by Anthropic, and excludes organizations with HIPAA readiness enabled.